`TRANSFORMATION_NOTES.md` is the file Claude writes in Step 4 of the code-modernization plugin's `modernize-transform` command, at `modernized/$system/$module/TRANSFORMATION_NOTES.md`. It holds:

- a mapping table, per behavior, from legacy file:lines to target file:lines
- deliberate deviations, with rationale
- what was not migrated (dead code, unreachable branches) and why
- the canary result, from temporarily breaking the new code to see tests fail
- the count of executed equivalence cases
- follow-ups for the next dependent module